Retrying the same request is what a subtitle localization tool does when delivery of a finished job fails with a 404. The retries fail too, and the translated file never reaches the conversation.

For `thread_not_found` on a message thread in the Claude Messages API, the recovery is a replay. The app takes its own copy of the conversation and sends it in a new create request, the kind that starts a thread, with the async tool result included. A create request accepts every result that a request without `thread` accepts. This depends on the app storing the history itself. The handler also has to stay in place afterwards: the new thread can expire like the old one, and on some threads each request with a later result returns the same error again.